**Seeing what will change before a Claude Design project moves**

Before committing a standalone Claude Design project to Claude, its owner gets a list of what carries over, what behaves differently, and what's left behind, plus the option to save a .zip copy. That list is the move review, launched at claude.ai/design from the project's pop-up or its top banner. Nobody but the owner can move the project. After confirming, the owner keeps the browser tab open until the move completes, then finds the project as an artifact on Claude's Artifacts page.